**Does the Claude tool runner work on Google Cloud or Microsoft Foundry?**

*New here. My company has Claude on Google Cloud and another team has it on Foundry. Does it matter whether the Google setup is run by Google or by Anthropic?*

For the tool runner it doesn't matter. This SDK helper, which executes your tool functions and handles the back-and-forth with Claude, has identical support on Claude Models on Google Cloud (Anthropic managed), Claude Models on Google Cloud (Google managed) and Microsoft Foundry. On all three you can use it with the Messages API, for all models, with beta status.

None of those three platforms lists Managed Agents support for the tool runner. That pairing is listed, also in beta, for the Claude API and Claude Platform on AWS.